**Q: I was sure I could mint and delete API keys from Python through the organization resource. `client.beta.organization.api_keys.create` doesn't exist, though. Wrong name?**

A: The name isn't the problem. In the Anthropic Python SDK, the beta resource `client.beta.organization.api_keys` has no create method and no delete method. It offers three operations:

- `retrieve(api_key_id)` sends GET /v1/organizations/api_keys/{api_key_id} and returns a `BetaAPIKey`.
- `update(api_key_id, **params)` sends POST to that same path and returns a `BetaAPIKey`.
- `list(**params)` sends GET /v1/organizations/api_keys and returns `SyncPage[BetaAPIKey]`.

With this resource you can look up one existing key, change one, or list them. Using `client` as your SDK client:

```python
keys = client.beta.organization.api_keys.list()
key = client.beta.organization.api_keys.retrieve(api_key_id)
```